**Why a `localhost` gateway fails over SSH in the Claude desktop app**

An LLM gateway running at `localhost` on your computer can't serve SSH sessions started from the Claude desktop app. In those sessions (Claude Desktop v1.40609.0 or later, with a gateway configuration), it is the remote machine that opens the connection to the gateway, the proxy that sits between Claude Code and the model provider. Check the gateway's address before you connect. Another route is to run the Claude Code CLI directly on the remote host and give it the gateway credential and `ANTHROPIC_BASE_URL` on that host.